**Why voice dictation ends on its own in Claude Code for VS Code**

Dictation in Claude Code's VS Code extension runs for at most 2 minutes, and it also cuts off once it has gone 15 seconds with no speech that it recognizes. Words already transcribed are not lost in either case. To explain such an automatic stop and confirm that the text remains, Claude Code 2.1.307 (October 21, 2026) added a notice shown on the microphone button.